`onUserNetworkStatusChanged` is a callback in the Zoom Meeting SDK for Windows that delivers real-time quality updates for all users in a meeting, not just the local user. An app receives these updates by overriding the method in a class that implements `IMeetingServiceEvent`. The Zoom plugin's service quality example names its class `MeetingServiceEventListener`:

```cpp
class MeetingServiceEventListener : public IMeetingServiceEvent {
public:
    void onUserNetworkStatusChanged(
        MeetingComponentType type,
        ConnectionQuality level,
        unsigned int userId,
        bool uplink
    ) override {
        std::cout << "[QUALITY] User " << userId
                  << " quality: " << level << std::endl;
    }

    // ... other IMeetingServiceEvent methods
};
```